A first-week plan for a new hire makes a good first HR task for Claude, because a task done several times before has a result that is easy to judge. The request has three parts. It says who the plan is for and in what form, such as a doc the hiring manager can edit, which opens beside the chat. It names the sources to use and cite, such as the onboarding template and the manager's notes. It asks Claude to list assumptions and to flag missing or unconfirmed items instead of filling them in.